**What limits a multi-agent run, and how to adjust it**

Token budget, not script size, is what restricts how far a fact-check can grow from ten claims toward hundreds of items. More verification raises the bill, and routing some stages to a cheaper model can lower it. For a Claude Code dynamic workflow, both choices are made by describing the structure explicitly in the prompt, since the harness described there is the harness that gets built. Checking the per-run cost shows what those choices amount to.